When the `whsec_` value for a Claude Managed Agents webhook endpoint needs replacing, the endpoint's signing secret can be rotated. This matters because the original value is shown only once, at creation. No programmatic endpoint-management API is available yet, so go to the Console and return to the page where you registered the endpoint: **Manage -> Webhooks**.